Rafael's nightly job copies his organization's member list into a reporting database. It decides when to stop by counting: if a page holds as many members as he asked for, it requests another one. He would like a signal that doesn't depend on arithmetic.

Every response from the Claude API's List Users endpoint, `GET /v1/organizations/users`, includes `has_more`, a boolean that indicates whether further results exist in the requested page direction. His loop becomes simple. While `has_more` is `true`, he sends the response's `last_id` as the `after_id` query parameter to get the next page, and when it is `false`, he stops.

The flag follows the direction of the request. When Rafael pages forward with `after_id`, it describes results further ahead. When he pages backward with `before_id`, it describes results further back.